`client.messages.create(..., stream=True)` is the lower-memory way to stream in the Anthropic Python SDK. It returns only an iterable of stream events and never builds up a final message object. Code that needs the accumulated text or the finished message should use the `client.messages.stream(...)` helper instead.

```python
from anthropic import Anthropic

client = Anthropic()

stream = client.messages.create(
    max_tokens=1024,
    messages=[{"role": "user", "content": "Hello, Claude"}],
    model="claude-opus-5-6",
    stream=True,
)
for event in stream:
    print(event.type)
```